**Q: Free seat on the Claude scientists plan. What's in it?**

The free tier of the Claude Team plan for scientists is the Standard seat, priced at $0 per month under promotional pricing against a regular price of $20 per month. The minimum is 1 seat. Each Standard seat includes:

- Access to Claude Science (Anthropic's research workbench), Claude Code and Cowork
- Plugins for scientific databases and skills
- Shared projects and file creation
- Central billing and administration
- Single sign-on (SSO)

The $0 rate is for verified research groups and lasts 12 months from sign-up. It has limited availability and is confirmed only after verification.